After switching a knitting-pattern app from `claude-opus-4-6` to `claude-opus-4-7`, a developer reruns her cost estimate for the feature in which Claude corrects stitch counts in pattern files. Her formula still uses the old fixed overhead per request, and she wants to know if it holds.

It does not. The feature relies on the text editor tool, and including `text_editor_20250728` in a Messages API request adds input tokens on top of the base tokens. The amount depends on the model:

| Model | Additional input tokens |
| --- | --- |
| Claude 4.7 and later models, Claude Mythos Preview | 974 |
| Claude 4.6 and earlier models | 745 |

Her move from Claude Opus 4.6 to Claude Opus 4.7 crosses that line, so the tool's overhead rises from 745 to 974 tokens, which is 229 more per request. Those tokens follow the standard input pricing of the model in use.